# Troubleshooting: a Claude API request was declined, but no error handler ran

**Symptom.** An application calls the Claude API, the request is declined, and the retry logic attached to API errors never runs.

**Cause.** Some Claude models have safety classifiers that can decline a request. This is called a classifier refusal, and it arrives as a normal response, not as an error. Code that only watches for errors therefore misses it.

**Fix.** Claude Platform offers two ways to retry a refused request on another model, known as a fallback model.

- *Server-side fallback:* the API performs the retry itself, inside the same call, and your application receives one response.
- *Client-side fallback:* a middleware in the Anthropic SDKs performs the retry, using the fallback models that you list. SDK middleware is a hook that runs before each request is sent and after its response is received.

**Cost of the retry.** Prompt caching stores a prompt prefix for reuse, and writing that cache has a price. Fallback credit addresses the move to a second model: the retry is billed as though the conversation had been on that model from the beginning, so the prompt-cache write is not paid twice.

**Seeing the requests involved.** OpenTelemetry support traces Messages API requests, tool uses and Managed Agents sessions using records called spans. SDK tracing has the Anthropic SDK emit a span in your application for each request it sends and each tool that its tool runner runs. API tracing has the Claude API send spans to your observability platform for each model request and tool use that it runs. The first gives your application's view and the second gives the API's.